The documented example for `anthropic_beta_vault_credential` in the Anthropic Terraform provider creates a static bearer credential. It sets `vault_id` to the `id` of an `anthropic_beta_vault` resource, fills `auth.static_bearer` with `token_wo`, `token_wo_version = 1` and `mcp_server_url`, and adds `display_name` and `metadata`. The token and the URL are placeholder values.

```terraform
resource "anthropic_beta_vault_credential" "example_beta_vault_credential" {
  vault_id = anthropic_beta_vault.example_beta_vault.id
  auth = {
    static_bearer = {
      token_wo         = "bearer_exampletoken"
      token_wo_version = 1
      mcp_server_url   = "https://example-server.modelcontextprotocol.io/sse"
    }
  }
  display_name = "Example credential"
  metadata     = { environment = "production" }
}
```